**I read that Webflow lets agents make website changes too, and not only people. True?**

True. In Anthropic's description, Webflow helps marketers, designers, developers and agents make changes, with controls and governance built in. It provides built-in tools to build, manage and optimize websites. Webflow is listed on Claude Marketplace, the catalog where teams find partner tools and services to help them get more from Claude, and it was among the tools for marketing and creative work that Anthropic announced on November 4, 2026.